Claude Opus 5.5 is an example of a model that does not require data retention on the Claude API. Using such a model lets an organization keep zero data retention (ZDR) and avoid the error "In order to access this model, your organization or workspace must have data retention enabled.", which appears when a model requires 30-day retention and a Legacy ZDR (legacy zero data retention) arrangement does not cover it. Enterprise Frontier Safeguards is another way to keep ZDR, open only to organizations that qualify for it.